For an airline support assistant, the non-promptable classification on Claude Platform rests on limited output. End customers ask questions in their own words, but answers are drawn only from the airline's flight data, its policies, and the customer's bookings. Every answer is checked against those sources before display, and other requests are declined. Claude Platform classifies offerings as promptable or non-promptable by what end customers can do, so this result describes the typical version with these limits in place.